**What to show beside "use the model's own setting"**

A no-code chatbot builder for small gyms lets owners pick a Claude model and, optionally, how hard it should think. When the owner leaves that blank, the developer wants the interface to display the value that will apply.

Anthropic's model comparison gives this as "default effort": the default of the `effort` parameter on the Claude API. Effort steers adaptive thinking, in which the model decides how much to think.

| Default | Models |
| :-- | :-- |
| `high` | Claude Sonnet 5, Claude Fable 5.2 |
| `medium` | Claude Opus 5.6, Claude Sonnet 5.6, Claude Haiku 5.5 |

The label has to change with the selected model, even between the two Sonnet versions. If the builder ever adds a model that is listed without a default effort value, it should hide the control, because such a model does not support the parameter.